**Google credentials, not an API key, for Anthropic-managed Claude on Google Cloud**

Although Anthropic operates Claude Models on Google Cloud (Anthropic managed), a Claude apps gateway authenticates to it with Google credentials instead of an API key. You can rely on Application Default Credentials or point at a service account key file. Both choices are written in the `auth` block of the `anthropicGoogleCloud` upstream in `gateway.yaml` (Claude Code v2.1.307 or later): `auth: {}` for the first, and a file path for the second, as below. The resulting identity needs `roles/claude.user` on the project.

```yaml
  - provider: anthropicGoogleCloud
    project_id: example-prod
    workspace_id: wrkspc_01ABCDEFGHIJKLMN
    auth: { service_account_json: /secrets/sa.json }
```